**Getting 503 `storage_not_ready` from the Messages API while testing my new bucket. Broken setup?**

Try the request again in a minute. On Claude Platform, that is the response to a 503 error with the code `storage_not_ready` from Messages API requests to a workspace that you've put on customer-owned storage for Enterprise Frontier Safeguards (EFS, in beta). Customer-owned storage keeps the workspace's Sealed Safety Data in a bucket in your own cloud account.

While testing, use a credential for the workspace that you attached the bucket to, and keep sensitive data out of the requests. After sending them, list the bucket's `slab/` folder to see whether objects arrive.